Once an incident is marked closed, a Claude Enterprise member whose spend cap was raised for it should return to their earlier state. Which action does that depends on the starting point. A member who already had their own limit, called a per-user override, gets the previously recorded value written back. A member who had none needs the incident override removed, and the Spend Limits API does that with this request:

```
DELETE /v1/organizations/spend_limits/{spend_limit_id}
```